Two components make up Enterprise Frontier Safeguards (EFS), the beta Zero Data Retention offering for eligible organizations using Claude's most capable models. Customer-owned storage is a bucket in your cloud account that receives Sealed Safety Data: prompts, responses, and model reasoning, encrypted in Anthropic's format and unreadable to your team even there. Safety Case review means your team receives, investigates, and responds to the flagged cases that Anthropic sends, since Anthropic Human Review is always off. EFS is not a HIPAA-eligible service, so don't send protected health information to an EFS workspace.